**Q: Is adding one tool to `tools` harmless once a conversation carries a compaction summary? I'd hate to lose Claude's earlier reasoning.**

It depends on whether turns were kept. With on-demand compaction on the Claude API (beta `compact-2026-09-04`), the turns that remain after the `compaction` block keep valid thinking only while `system` and `tools` match what the compaction request had. Changing either can invalidate that thinking, and it has no other effect: the block is still accepted. One exemption exists, for a `defer_loading: true` tool that nothing has referenced.

To lose no thinking, do it in two steps. Compact the whole conversation so that no turns are kept, then send the new `system` or `tools` on the next request.